**Why does counting tokens fail when I point to a PDF by link?**

*The Messages API accepts my PDF when the document block uses a URL, so I figured Claude's token counter would take the same request. It errors out. What am I missing?*

The token counting endpoint (`messages/count_tokens`) is narrower than the Messages API on this point. A `document` block whose source is `url` or `file` isn't supported there, and the request returns an `invalid_request_error`. PDFs can still be counted, provided you send the content base64-encoded, with a source of type `base64`. The PDF requirements are the same ones the Messages API applies. To fix your request, get the file's bytes, encode them as base64, and submit that version for counting.